**Q: Our credit memos follow the same template every time. It sounds like Claude's "skills" are meant for that sort of standardized work. Am I reading it right?**

A: Yes. Skills are reusable, encoded workflows made of instructions, templates and optionally scripts, and they are best used for work that follows a standard format. Anthropic's guide "Claude for the financial industry" uses your case as an example: a credit memo skill captures the firm's template, required disclosures and formatting. Its other example is a KYC skill, which captures the onboarding checks the compliance team runs on every new client. Anthropic calls skills especially valuable in heavily regulated industries like financial services and insurance, where consistency matters.